**I'm new to on-call. Code search tells me a merged change isn't in the file, which can't be true. Does Anthropic's On-Call Kit cover this?**

It does, under the rule "Suspect the instrument before the system," which applies when evidence says something impossible. The instrument is whatever tool produced the evidence. The deploy-rollout triage reference in the On-Call Kit (anthropics/oncall-kit) illustrates the rule with a fictional incident: code search reported that a webhook-send call "wasn't in the file" on the deployed revision, even though the call was in the template history. The search tool had mis-detected the file as binary and silently skipped it. A read pinned to a commit SHA showed that the call had been present all along. The detour cost the fictional responders an hour, lost to the tool and not to the system under investigation.